# Why agents need schema conformance: strict tool use in the Claude API

When Claude calls a tool through the Claude API, it produces an `input` object that your code passes to a function. Each tool definition carries an `input_schema`, a JSON Schema that describes the shape of that object. An agent, meaning a program that lets Claude act through such calls, is only reliable if the arguments conform to the schema.

Without strict mode, conformance is not guaranteed. Claude might return an incompatible type, such as the string `"2"` where the number `2` is expected, or it might leave out a required field. Either mistake can break the receiving function and surface as a runtime error.

A booking system shows the problem concretely. Suppose its function needs `passengers: int`. In non-strict mode, the argument might arrive as `passengers: "two"` or as `passengers: "2"`, and neither is an integer. Once the tool is marked `strict: true`, the response contains `passengers: 2`.

Strict tool use is the name of this feature. Setting `strict: true` on a tool definition makes Claude's inputs for that tool follow its JSON Schema, so the function behind the tool gets correctly typed arguments.

The guarantee is tied to the stop reason, the value that reports why the response ended. When that value is `tool_use`, two things hold:

1. The `input` field of the `tool_use` block strictly follows the tool's `input_schema`.
2. The tool `name` is always valid, meaning it comes from the tools you provided or from server tools.

Code that executes strict tool calls should therefore read the stop reason first and rely on both properties only when it equals `tool_use`.